Anyone who would rather skip the downloadable Quick Setup Tool can still create a custom GitHub App for Claude Code Action from the manifest. GitHub's "Create from manifest" option, located at https://github.com/settings/apps/new for personal accounts or in an organization's app settings, accepts pasted JSON. What goes in there is the content of `github-app-manifest.json` from the action's repository.